New conversations are the place to introduce a revised system prompt or tool set when moving Messages API code from Claude Haiku 5.5 or Claude Sonnet 5.5 to Claude Sonnet 5.6. A conversation already under way is handled separately if it has been edited or has to be: it either runs to its end on the model it is using, or its failing thinking blocks get dropped. The reason is the prefix check, which confirms that nothing before a returned thinking block changed and which applies to blocks from those two 5.5 models too.